design-space-explore, a skill in the Claude for Manufacturing plugin, works only from a model the engineer already has and generates variants of it in Autodesk Fusion. It does not design from scratch. The skill gives its own reason for this limit: the constraint "is what makes the output trustworthy and reviewable rather than a pile of new geometry nobody asked for."